**Zoom Meetings API: base URL and OpenAPI JSON**

The Zoom Meetings API reference in the partner-built Zoom plugin (anthropics/knowledge-work-plugins) gives two addresses for working with the API. Its base URL is `https://api.zoom.us/v2`. Its canonical OpenAPI JSON, the Zoom API Hub document that the plugin's endpoint inventory mirrors, is published at https://developers.zoom.us/api-hub/meetings/methods/endpoints.json. For authentication details the reference points to a separate file, `authentication.md`.